"The launch, practice and wrap-up add up to 50 minutes, but my period is 45," a middle school math coach says while checking a generated plan. She also sees several levels of titles and wants to know which is which.

In the `k12-lesson-plan-creation` skill (repository anthropics/k12-teacher-skills), lessons are written into `lesson.json`, whose `shared` block carries the lesson's `duration`. The phases of the lesson sequence use `phase_header`, which renders as an h2 with minutes, and the `minutes` across all phase headers should sum to `shared.duration`. A 45-minute lesson could be split like this:

```json
[
  {"type": "phase_header", "name": "Launch", "minutes": 10},
  {"type": "phase_header", "name": "Practice", "minutes": 25},
  {"type": "phase_header", "name": "Wrap-up", "minutes": 10}
]
```

For the other titles, `h2` marks a sub-section inside a section, and `h3` is a title above a single block, such as a table, a list group or the look-fors.